**Q: There seem to be two ways to hand my OIDC JWT to the Anthropic SDK for federation. How do I choose?**

Go by how your platform delivers the token. For Workload Identity Federation (WIF) on Claude Platform, the SDK needs one of two variables.

`ANTHROPIC_IDENTITY_TOKEN_FILE` takes a filesystem path to the identity provider's JWT. The SDK opens that file again for every exchange, so a projected token that rotates on disk is always the current one.

`ANTHROPIC_IDENTITY_TOKEN` takes the JWT itself as a string. It suits platforms that inject the token as an environment variable rather than a file.

```bash
# The JWT arrives as a file
export ANTHROPIC_IDENTITY_TOKEN_FILE=/var/run/secrets/anthropic.com/token

# Or it arrives as a variable
export ANTHROPIC_IDENTITY_TOKEN=eyJhbGciOiJSUzI1NiIs...
```